**Q: I searched the Claude Platform documentation for a heading like "Bedrock rates" and came up empty. What does Anthropic actually call it?**

Look for "Cloud platform pricing". That is the name of the reference in the Claude Platform documentation that gives Anthropic's pricing details for Claude accessed through Amazon Bedrock. The word "Bedrock" isn't in the title, which is probably why your search missed it.

It is the Anthropic-authored reference for developers who call Claude on Bedrock's `bedrock-runtime` endpoint, the one that serves the `InvokeModel` and `Converse` APIs. AWS publishes its own material separately: the Amazon Bedrock pricing page at https://aws.amazon.com/bedrock/pricing/ and the Bedrock pricing guide in the AWS Bedrock user guide.